**When several Claude Code permission rules match the same call, does the most specific one win, like in CSS?**

No, specificity has no effect on the order. Claude Code has three kinds of rules:

- **Allow** rules let Claude Code use the specified tool without manual approval.
- **Ask** rules prompt for confirmation when Claude tries to use the tool.
- **Deny** rules prevent Claude Code from using the tool.

Evaluation always goes deny first, then ask, then allow, and the first match in that order decides the outcome. A call that matches a deny rule is blocked, however precise a competing ask or allow rule is. An allow rule takes effect only when no deny or ask rule matched the call.